**Giving a Python agent access to more directories**

Work that spans extra folders needs those folders made accessible to Claude. In the Python Agent SDK, their paths, as strings or `Path` objects, go in the `add_dirs` option of `ClaudeAgentOptions`, which starts as an empty list. Each path reaches Claude Code through its `--add-dir` flag. That has a side effect when the `project` setting source is in use: the folder's skills, commands and subagents get loaded too.

```python
from pathlib import Path
from claude_agent_sdk import ClaudeAgentOptions

options = ClaudeAgentOptions(
    add_dirs=[Path("../design-system")],
    setting_sources=["project"],
)
```